**Client-side compaction: measure, choose, record**

Client-side compaction is an application shortening its own Claude API history, as keep-tail and background schemes do. Neither has an append-only client-side form without the `compact-2026-09-04` beta (on-demand compaction), yet preserved thinking does not require rewriting them. Measure the scheme the product has, set `prefix_mismatch_behavior` to `error` or `drop_block`, and record the decision. For a summary written by your own code, remove the `thinking` blocks from the kept turns or send `drop_block`.